Every morning a warehouse planner copies stock numbers by hand into a dashboard she built as an artifact in Claude, so that coworkers see current figures. She would rather have the dashboard fetch them through the tool connection she already has.

Live sharing fits this. A member turns it on for one of their connectors (an MCP server) on an artifact. The calls the member approved then run with that member's access when other people view the artifact, as far as the organization's sharing settings allow. Results of those calls can be saved in the artifact.

Her administrator can see when such sharing starts through the Compliance API, which records it as `claude_artifact_connector_share_created`:

```
GET /v1/compliance/activities?activity_types[]=claude_artifact_connector_share_created
```